**Q: I just installed Anthropic's small-business plugin and connected my payroll and accounting tools. Is there a general policy for how its skills treat personal information?**

There is, and it is the same in every skill: use a personal field to do the work, but never reproduce it. The rule is written in a shared file, `small-business/shared/personal-data.md`, in the GitHub repository anthropics/knowledge-work-plugins. The file gives its reason plainly. Connected payroll, HR, tax, ledger, payments and support systems return more about a person than any deliverable needs. A skill may therefore read a sensitive field when a step depends on it, but the report, message or page it produces does not repeat that field.